Two kinds of connectors can be in play in a Slack channel: those an admin attached to the channel, and a member's own, such as a personal calendar or drive, which Claude can use for that member's requests. Work that runs as a scheduled routine stays on the first kind. Anthropic specified this for Claude Tag (beta) in its Claude changelog entry of September 24, 2026, which introduced the use of personal connectors in channels.